Lina, a data scientist, prototyped a Claude-based ticket classifier in a Jupyter notebook and checked it on a few dozen examples. It ships next month, and she worries that a colleague's later prompt edit could lower accuracy without anyone noticing.

The Claude Cookbook classification guide treats notebooks as excellent for rapid iteration and exploration, but says production classification systems need more robust evaluation infrastructure:

- Larger test sets of hundreds or thousands of examples, not just the 68 the guide uses
- A/B testing of prompt variants with different phrasings, structures and approaches
- Comparisons across Claude models, such as Haiku vs Sonnet
- Regression detection, which confirms that prompt changes don't hurt accuracy
- Version control that tracks prompt performance over time

For this the guide points to dedicated tools such as Promptfoo, an open-source LLM evaluation toolkit. Regression detection is the item that covers Lina's worry.